Because the rest of its infrastructure already lives on Google Cloud, an agricultural-sensor company runs its irrigation-advice feature on Claude Models on Google Cloud (Google managed). A developer filling in the internal wiki searches Anthropic's pages for how long requests are kept and starts copying the Claude API terms.

Those terms describe platforms where Anthropic is the data processor, and this is not one of them. On Claude Models on Google Cloud (Google managed), and likewise on Amazon Bedrock, the cloud provider is the data processor. The equivalent retention controls are described in those platforms' own data retention and compliance documentation.

The developer links the wiki entry to Google Cloud's documentation instead. The exact offering name deserves a check, since Claude Models on Google Cloud (Anthropic managed) is a different offering, and there Anthropic is the data processor.